Because project tag values are compared exactly, with letter case counted, `Sales` and `sales` are two different values on the same tag key's list, and no value appears twice under one key. The text to add must run from 1 to 256 characters. It is sent as a string in the `value` field, the single parameter in the request body of the Claude Admin API's Add Project Tag Value endpoint, which eligible Claude Enterprise organizations can use in beta.